**Which parts of the report have word targets in the initiating-coverage skill, and which matter most?**

The quality checklist in Task 5 of Anthropic's initiating-coverage skill (equity-research plugin) marks two as critical: Projection Assumptions at 2,000-3,000 words and Scenario Analysis at 1,500-2,000 words. The remaining targets are:

- Financial Analysis: 1,200-1,800
- Management Bios: 1,000-1,400 (300-400 per executive for 3-4 executives)
- Investment Thesis: 800-1,200
- Company Description: 800-1,200
- Growth Drivers: 800-1,200
- Valuation Methodology: 800-1,200
- Products & Services: 700-1,000
- Risk Assessment: 600-900

Claude checks each count before delivering the report.